Henrik wants all of his team's Claude work to run in one region. His current method is a chat message asking colleagues to pick only the models that start with `eu.`, while the other IDs stay in the picker.

That reminder doesn't cover automatic switching. In Claude Desktop 20.10192.0 or later, Claude Desktop on third-party (3P) can move work to another model without asking the user. When a model leaves the list, the replacement can share the region parts of the first entry, or the work can fall back to the default model wherever that runs. Work on a `global.anthropic.` model can move to any listed ID.

The fix belongs in the administrator's configuration: `inferenceModels`, the key that lists the models the picker offers, should hold only model IDs for that region. For Henrik, that means only `eu.anthropic.` IDs such as `eu.anthropic.claude-opus-5`, the first entry included.